**`NUDGE_TURN` in the advisor tool nudge loop**

`NUDGE_TURN` is a constant in Anthropic's Python example loop for the advisor tool, a beta Claude API feature that lets an executor model consult a stronger advisor model. It names the assistant turn before which a reminder to call the advisor is injected, provided no advisor call has happened yet. The default is 2, which typically delivers the reminder after the model has oriented on the task but before it has committed to an approach.

```python
NUDGE_TURN = 2  # inject before this assistant turn if no advisor call yet
```